**Q: What does a Python `can_use_tool` callback return in the Claude Agent SDK when Claude asks a clarifying question, versus when I just want to let a tool run?**

Both cases return `PermissionResultAllow`, imported from `claude_agent_sdk.types`, and only `updated_input` differs. For `AskUserQuestion`, the tool behind clarifying questions, it holds the original questions and your answers. For other tools, passing `input_data` back approves the call unchanged.

```python
from claude_agent_sdk.types import PermissionResultAllow


async def can_use_tool(tool_name, input_data, context):
    if tool_name == "AskUserQuestion":
        answers = {}  # fill in: question text -> selected label
        return PermissionResultAllow(
            updated_input={
                "questions": input_data.get("questions", []),
                "answers": answers,
            }
        )
    return PermissionResultAllow(updated_input=input_data)
```

The final line auto-approves every other call that reaches the callback, so prompt the user there if you want real approval.